Preparing a meetup talk about a pub-trivia generator, a developer writes a slide claiming that Claude Platform on AWS beats Claude in Amazon Bedrock for everyone. A friend reviewing the deck asks whether any audience member should choose the other way.

Some should. Organizations in regulated industries that require FedRAMP High, or that need AWS to be the sole data processor, should use Claude in Amazon Bedrock. Bedrock runs entirely on AWS-controlled infrastructure. AWS is the operating party there, and AWS processes the inference data, meaning the inputs sent to the model and the outputs it returns.

Claude Platform on AWS assigns both roles to Anthropic: Anthropic operates the stack and is the inference data processor, with AWS handling authentication, IAM-based access control, and Marketplace billing. The corrected slide lists those two requirements as reasons to pick Bedrock.